A documentary distributor has a finished draft asking a video platform to remove an uploaded film. Before anyone signs, its rights manager wants a last checklist of what must be true.

The takedown skill in the ip-legal plugin of `anthropics/claude-for-legal` provides one in its send-mode gate, the warning shown before a DMCA takedown notice is delivered. It asks for four confirmations before the notice leaves:

1. The user owns the copyright, or holds an exclusive license with takedown authority.
2. The accused use is not authorized, after checking licenses, grants and any prior consents.
3. Fair use was considered per *Lenz* (*Lenz v. Universal*, which requires considering it before sending), and the conclusion is on the record.
4. Whoever has authority to sign approves sending.

The gate's reason is that a takedown is sworn under penalty of perjury and §512(f) creates liability for knowing material misrepresentations.